A furniture wholesaler's reporting assistant has paused: a script that Claude wrote asked for customer rows, the backend ran the query, and the developer now holds the data but is unsure how to hand it over.

In programmatic tool calling on the Claude API, Claude's code calls your tools from a code execution container (version `code_execution_20260120` or later). You answer with a `user` message holding a `tool_result` block. Copy the `id` of the `tool_use` block into `tool_use_id`, and place the result in `content`, for example as a JSON string:

```json
{
  "role": "user",
  "content": [
    {
      "type": "tool_result",
      "tool_use_id": "toolu_abc123",
      "content": "[{\"customer_id\": \"C1\", \"revenue\": 45000, \"orders\": 23}]"
    }
  ]
}
```

The running code receives that content. The continuation request also needs the conversation history, the paused response's `container` ID and the same `tools` array.